**A guardrail filter that never runs on gateway traffic**

Attaching an Amazon Bedrock guardrail to a Claude apps gateway upstream does not activate all of its filters. Bedrock applies some filters only to tagged input, and prompts leave the gateway untagged by default, so those filters are skipped. To have the gateway add the tags, set `input_tagging` in the `guardrail` block of `gateway.yaml`, on a gateway server running Claude Code v2.1.316 or newer. Try it on a test gateway first, because Bedrock's documentation says filters stop evaluating untagged content once a request has tags.